No header has to be typed by hand to list agents, a beta resource, with the `ant` CLI for the Claude API. The short command below passes no beta or version header, yet the example trace that it prints to stderr contains both. The version header reads `Anthropic-Version: 2026-10-21`, and the beta header reads `Anthropic-Beta: managed-agents-2026-04-01`. Each was added by `ant` on its own.

```bash
ant --debug beta:agents list
```